**CLAUDE.md plus an output style: instructions, not enforcement**

CLAUDE.md (always-loaded project facts and rules) and an output style (Claude's role, tone, and response format) can be used together in Claude Code. Claude follows both as instructions, which means neither one is enforced. Anything that has to happen every time should be a hook, which runs your script, HTTP request, MCP tool call, prompt, or subagent when Claude Code reaches a lifecycle event.